`client.beta.files` is used for the session-scoped file list in Claude Managed Agents (beta) for a single reason: it lets the call pass the `managed-agents-2026-04-01` header, which filtering by `scope_id` (a session ID) requires. Upload and download are not tied to that namespace and also work on `client.files`. The list call in the TypeScript SDK looks like this:

```ts
client.beta.files.list({
  scope_id: session.id,
  betas: ["managed-agents-2026-04-01"],
});
```